`valuation-methodologies.md` is a reference file of the initiating-coverage skill, which belongs to the equity-research vertical plugin in Anthropic's financial-services GitHub repository (anthropics/financial-services). Titled "Valuation Methodologies for Equity Research", it gives guidance on what it calls the three primary valuation methodologies used in equity research: Discounted Cash Flow (DCF), Trading Comparables and Precedent Transactions. Its table of contents lists a fourth part after those three, Valuation Reconciliation.